Every month Adaeze, a financial planning analyst, explains budget swings using dashboards built in Tableau. She would like to know whether Anthropic's finance plugin arrives with a link to her dashboard tool before she plans her reporting around it.

It does not include one. In Anthropic's `knowledge-work-plugins` GitHub repository, the finance plugin defines an Analytics / BI category with the placeholder `~~analytics`, the name plugin files use for whichever analytics tool the user connects. The category has no included server because, in the words of the plugin's connector table, there are "no supported MCP servers yet." An MCP server is what connects the plugin to an outside tool. Tableau, Looker and Power BI appear in the table as other options. Adaeze's tool is on that list of options, but she shouldn't expect to find a Tableau server pre-configured in the plugin.